Omar's MCP tool has a vague name, a two-word docstring and long comments inside the function explaining how it should be called. He expected Claude to read those comments and is puzzled that they seem to make no difference.

Claude never sees an MCP tool's Python code. It gets a tool definition that the MCP Python SDK builds from the function: the function name becomes `name`, the docstring becomes `description`, and the type hints become the types in `inputSchema`, which lists the inputs Claude can send. Claude relies on those three parts to call the tool correctly, so each needs to be clear. Omar rewrites the top of his function, using version 2 of the SDK:

```python
@mcp.tool()
async def find_available_rooms(
    day: date, hour: int, people: int = 1
) -> dict[str, Any]:
    """Find rooms that are available for one hour and seat enough people."""
```